**Skipped and doubled runs at daylight saving changes in Managed Agents**

A Claude Managed Agents deployment can miss a run when clocks spring forward past its scheduled time, and can fire twice when clocks fall back over it, because schedules follow the local wall clock. Choosing UTC or staying out of 1–3 AM avoids the problem. The timing is written as a POSIX cron expression with five fields, precise to the minute, plus an IANA `timezone`:

```
min hour dom month dow
```

To check the next fire times, read `schedule.upcoming_runs_at` in the response.